**How should a slow tool lookup reply?**

*Our catalog lookup takes a while and answers Claude with `tool_reference` blocks. Plan: send "searching…" first, then the references with a short note attached. Any problem?*

There are two. With async tools on the Messages API, the "searching…" reply would be a running result, a `tool_result` with `status: "running"` that leaves the call open. A call whose result has `tool_reference` blocks, as in custom tool search, can't be async, so that first reply isn't allowed.

The note is the second problem. Let the lookup finish, and then answer the call with one final result (a `tool_result` without the running status) that has only the `tool_reference` blocks. Your other slow custom tools can still be async.